# Runbook: Four Gates Before Changing a Session's Tools

Use this procedure when a Claude Managed Agents session (beta) needs different tools or MCP servers while it is in use. No new agent version is required. You update `agent.tools` and `agent.mcp_servers` on the session itself, and the underlying agent is left as it was.

**Gate 1: Is the status `idle`?** The agent configuration can be updated only in that status. In the Python SDK:

```python
retrieved = client.beta.sessions.retrieve(session.id)
print(f"Status: {retrieved.status}")
```

If the answer is `idle`, skip to gate 3.

**Gate 2: Can you afford to interrupt?** A `running` session is brought to `idle` by sending a `user.interrupt` event on its own and then waiting for the status to change. Check first whether the session uses async tools. Such a session may show `running` while the agent does nothing but wait, and an interrupt ends the work being waited on.

**Gate 3: Have all workflow runs ended?** An open workflow run blocks the update with a 400 error. It makes no difference whether the run is executing or paused, or that the session reports `idle`. The interrupt from gate 2 does not close a run. Either send a `user.message` asking the agent to stop its runs, or hold off until each one has ended.

**Gate 4: Is the array complete?** Whatever you send as `tools` or `mcp_servers` becomes the entire new value, and omitted entries disappear from the session. To keep current entries, `GET` the session, edit the array it returns, and `POST` the result back.

Send the update once all four gates pass.